**Glossary of Verification Portal labels for linked cloud accounts**

A linked cloud account is an AWS account, Google Cloud project or Azure subscription that has been linked to an Anthropic organization through the Verification Portal. These labels appear while you link and afterward.

**Internal use / Customer use.** The two possible answers when the portal asks what the account is used for. The question can appear for an AWS account or a Google Cloud project. The answer has two consequences. Certain access levels work only with **Internal use**, and changing the answer later requires Anthropic support. Settle the answer with your team before you reach this screen.

**Done.** The button that ends the linking flow. Clicking it takes you to the account's own page in the portal.

**Linked.** The status that the account's page shows after a successful link. Treat any other status, or an error, as something to look up in the Linked cloud accounts troubleshooting guide, which matches what the portal shows to its fix.

**How to revoke.** The part of the account's page that explains how to remove the verification access you granted in your cloud. On AWS, that access is a role named `AnthropicVerification`. On Google Cloud, it is read-only access to the project's basic details and IAM policy. On Azure, it is the Reader role on the subscription. You may remove the access whenever you choose, and the account stays linked. An AWS account or Google Cloud project whose access has been removed can't be refreshed until you grant the access again.